# On-call handoff: three open 404 tickets on the Compliance API sync

All three tickets show status 404 and type `not_found_error` from Anthropic's Compliance API. They have unrelated causes.

**Ticket A: bare `Not found` with a working key.** The failing call is a flagged message read, and the job sends its usual key. That read takes an access token for flagged messages instead of a key, so try the token first. Two similar traps are worth knowing. On Claude Platform on AWS and on Claude Models on Google Cloud (Anthropic managed), requests use the platform's credentials instead of a key. On transparency log endpoints, a valid key can get the same bare body when there is no log it can read.

**Ticket B: a chat is listed, but its contents 404.** The reporter suspects a bug. It matches normal behavior: when a user deletes a chat in claude.ai, the attached files, tool-generated files and artifacts are usually deleted with it, although some exceptions remain available. The chat stays listed while the IDs of its deleted content return 404.

**Ticket C: a batch of mixed file IDs.** Sort the batch and take the first step that matches each ID.

- If the ID came from a `generated_files` array on a chat message, look up that chat, even when the error text says `File not found`.
- If it starts with `claude_proj_file_`, call `GET /v1/compliance/apps/projects/{project_id}/attachments` to list the project's attachments.
- If it starts with `claude_file_`, compare it with recent `claude_file_uploaded` and `claude_file_deleted` activities in the Activity Feed, then search for `claude_chat_deleted` on the parent chat. A match there probably makes it another case of ticket B.